**Brek plugin for Claude: which tools, exact names?**

The Brek - Hotel Wholesale Booking plugin provides three tools, according to its Claude marketplace listing:

```
search_accommodations
get_accommodation_details
get_accommodation_offers
```

The search tool uses the plural "accommodations", while the two `get_` tools use the singular "accommodation". Their names line up with activities the listing describes for Brek: searching hotels, inspecting property details and comparing room offers. None of the three is named for payment or booking, which fits the listing's statement that exact private prices, sign-in, payment and booking are completed on brek.com.